**Can I export the Breakdown table to a spreadsheet? Any row cap?**

Yes to both. On the Analytics **Breakdown** tab (beta) of the Claude government organization admin portal, click **Download CSV** to save the table. The file holds up to 50,000 rows. Before downloading, set **First day** and **Last day** (a range of up to 31 days), choose **Group by**, **Each row covers**, and **Sort by**, and click **Apply** so the table shows what you want to keep. This button is separate from the **Download** menu found outside the **Breakdown** tab, which saves the page's other usage and credit figures as single CSV files or, with **All**, as a ZIP archive.